# Self-service or account team? Sorting EFS storage changes

Some changes to customer-owned storage under Enterprise Frontier Safeguards (EFS), which is in beta, can be made entirely by your own administrators. Others begin with a conversation with your Anthropic account team. The table sorts the common cases for an Amazon S3 bucket.

| Change | Who is involved | Why, or how |
| --- | --- | --- |
| S3 to another S3 bucket on Claude Platform | You | Use the Claude Console or the Admin API. |
| S3 to Google Cloud Storage | Account team first | Anthropic limits the number of buckets. |
| Any bucket change on Claude Platform on AWS | Account team first | Ask before you change it. |
| Reselecting a bucket after deleting its CloudFormation stack | Account team first | Redeploying the template doesn't restore Anthropic's access. |
| Recreating IAM roles removed with Terraform | You | A later apply creates them again. |

For the self-service move, the Admin API path has three calls in sequence. Register the new bucket, activate it, and then send the attach request carrying the new bucket's ID for each workspace that is on the old bucket.

When no workspace uses the old bucket any longer, it appears as **Draining** under **Storage destinations** in the Claude Console. Hold on to the bucket and to Anthropic's access for as long as that status shows. On Claude Platform, deleting the storage destination brings **Draining** to an end. On Claude Platform on AWS, the status stays, so plan for the bucket and Anthropic's access to remain in place.